**Re-priced caching result for Claude Sonnet 5.5**

The 5-minute prompt cache brought Claude Sonnet 5.5 triage sessions to $0.51 USD each on average at list prices as of October 12, 2026. Anthropic derived the uncached comparison, $3.70 USD, by re-pricing the recorded tokens of three unpaused 40-request sessions with every input token at the input price. That is an 86% saving, or 7.3 times cheaper. Using the model's launch cache-read price of $0.20 USD per million tokens gives 82%, so the improvement on Claude Sonnet 5's figure is due to cheaper cache reads.